**Test plan: checking a dream creation call**

Before wiring dreams into a scheduled job, a developer can confirm that one creation request behaves as expected. A dream is the Claude Managed Agents job that reorganizes an agent's memory store using transcripts of earlier sessions.

**Preconditions.** Dreams are in research preview on the Claude API. Access is requested at https://claude.com/form/claude-managed-agents, and the feature uses the beta headers `managed-agents-2026-04-01` and `dreaming-2026-04-21`.

**Call under test.** This Python SDK request omits `instructions`, which is optional. `client` is the SDK client, `store_id` identifies an existing memory store, and `session_a` and `session_b` are session IDs.

```python
dream = client.beta.dreams.create(
    inputs=[
        {"type": "memory_store", "memory_store_id": store_id},
        {"type": "sessions", "session_ids": [session_a, session_b]},
    ],
    model="claude-opus-5-6",
)

assert dream.id.startswith("drm_")
assert dream.status == "pending"
assert dream.usage.input_tokens == 0
```

**Further expectations.** The response is the complete `dream` resource, so more fields can be compared:

- `type` is `"dream"`, and `inputs` holds the memory store entry and the sessions entry.
- `outputs` is an empty array.
- `model` is an object, `{"id": "claude-opus-5-6"}`, although the request passed a plain string.
- `created_at` is set, whereas `session_id`, `ended_at`, `archived_at` and `error` are null.
- `output_tokens`, `cache_read_input_tokens` and `cache_creation_input_tokens` inside `usage` are 0, like `input_tokens`.

**Variant.** Repeat the call with `instructions="Focus on coding-style preferences; ignore one-off debugging notes."` and check that the same text appears in the `instructions` field of the returned resource.